A fitness coach, Andre, streams classes over Zoom with a custom app that draws his video behind an overlay. He wants his own picture mirrored when he watches himself, and his developer asks whether the setting would also work in the mode that lays out the whole meeting.

The option is `cameraModeMirroring` in the Zoom Apps Layers API. The partner-built Zoom plugin for Claude lists it for camera mode, the mode that overlays the user's own camera feed, from v5.13.5 onward, and marks it as not applicable to immersive mode, which controls the entire meeting view. The developer sets it on the `drawParticipant` call that draws Andre's own video, with `rtWidth` and `rtHeight` as the virtual camera frame size:

```javascript
await zoomSdk.drawParticipant({
  participantUUID: myUUID,
  x: 0, y: 0,
  width: rtWidth, height: rtHeight,
  zIndex: 1,
  cameraModeMirroring: true  // v5.13.5+ — mirror for self-view
});
```